**`for block in response.content`: covering every browser call**

`for block in response.content` is the Python iteration that a client of the Claude API's browser use tool (`browser_toolset_20260801`) needs on each turn. A turn may contain one `tool_use` block or several, possibly beside text blocks, so no fixed count can be assumed. Collect all the browser calls:

```python
calls = []
for block in response.content:
    if block.type != "tool_use" or block.toolset_name != "browser":
        continue
    calls.append(block)
```